**Listing and adding Information Barrier policies in Zoom**

A developer who wants to see the existing Information Barrier policies, or add a new one, works with a single collection path in the Zoom Accounts API.

```http
GET https://api.zoom.us/v2/information_barriers/policies
POST https://api.zoom.us/v2/information_barriers/policies
```

Reading the list uses `GET`, while creation uses `POST`. The Zoom plugin's rest-api skill, kept in the knowledge-work-plugins repository, gives the listing call the operation ID `InformationBarriersList` and the creation call `InformationBarriersCreate`, and notes that exact scopes should be checked on the Zoom API Hub operation page before implementation.